`starting_at`, `ending_at`, `group`, and `usage` are the fields on each row of the usage endpoint in Claude's Usage and Cost Analytics API, which is in beta. They form three parts. The two timestamps mark the period that the row covers. `group` is an object containing every dimension, such as `model` or `service_tier`. `usage` contains the metrics, and on the cost endpoint a `cost` object takes its place. This Python SDK example reads from all three parts:

```python
import anthropic

client = anthropic.Anthropic()

rows = client.beta.organization.analytics.usage.list(
    starting_at="2026-09-01T00:00:00Z",
    ending_at="2026-09-08T00:00:00Z",
    time_bucket_width="1d",
    group_by=["model"],
)

for row in rows:
    print(f"{row.starting_at} {row.group.model}: {row.usage.total_tokens}")
```